Someone who wants to explore data stored in ClickHouse without writing SQL or orchestration logic can do so by holding a conversation with an agent. The feature that provides this is ClickHouse Agents, which runs on Claude and comes built into ClickHouse Cloud, a fully managed analytical database listed in the Claude Marketplace as "Powered by Claude".